**I set a $10 budget on my Claude Managed Agents deployment. Is that one pot shared by all the runs? Also, if I clear it for a test, is it gone for good?**

It is not a shared pot. The deployment's `budget` is copied onto each session that the deployment fires, so every fired session gets its own $10 cap on list-priced spend. The amount is in cents:

```json
{
  "budget": {
    "type": "limit",
    "max_list_cost": { "amount": "1000", "currency": "USD" }
  }
}
```

Clearing it is reversible. A deployment's budget can be re-added after being cleared, and it can be added to a deployment that never had one. An individual session is stricter: its budget can be changed or removed by update, but never added after creation. Both resources are in the Managed Agents beta.